**HTTP method for editing an external key registration**

*Out of REST habit I was going to send a PUT to change an encryption key registration. Right verb on Claude Models on Google Cloud (Anthropic managed)?*

Use `POST` on the registration's own path. The three write operations and their IAM permissions are:

```text
POST   /v1/organizations/external_keys                     externalKeys.create
POST   /v1/organizations/external_keys/{external_key_id}   externalKeys.update
DELETE /v1/organizations/external_keys/{external_key_id}   externalKeys.delete
```

Creating and updating share a method, and the `{external_key_id}` in the path is what makes a request an update. Check the caller's role too. `roles/claude.user` and `roles/claude.viewer` can't call these routes, and a caller without the permission receives an HTTP 403 error. Only `roles/claude.admin` includes the `externalKeys` permissions among the three predefined roles.